**Telling a file-reading subagent where to look**

A subagent that works from files has to know where those files are. The Claude Cookbook recipe "Multiagent: coordinate a specialist team," built on the Claude Managed Agents beta, supplies that information in the system prompt of each file-reading specialist. The agent that scores customer stories and picks the two best, `case_study_picker`, is pointed to the directory `/mnt/user-data/case_studies/`. The agent that builds pricing options from a seat count and usage tier, `pricing_modeler`, is pointed to the single file `/mnt/user-data/pricing_rules.md`.